**Suggesting template values while a user types (MCP)**

Someone filling in a flight template may not know the exact airport code, and someone asking for a forecast may have typed only part of a city name. A Model Context Protocol (MCP) server can offer candidates from that partial text: "JF" as the `origin` of `travel://flights/{origin}/{destination}` might yield "JFK", while "Par" as the `city` of `weather://forecast/{city}/{date}` might yield "Paris" or "Park City". Both URIs are resource templates, meaning URIs with parameters to fill in. The method that returns the candidates is `completion/complete`, and the servers able to offer them are those that declare the `completions` capability.